**Q: We're about to set up single sign-on for Claude. Do I have to create a parent organization first?**

It depends on what kind of organization you have. The parent organization is the entity that holds single sign-on (SSO) settings for Claude and Claude Console. An Enterprise plan gets one automatically at the moment the organization is set up. A Team plan gets one automatically the first time someone starts domain setup, and this happens even if SSO is never turned on. Both Team and Enterprise customers can therefore go straight to SSO setup. Claude Console is the exception: a Console organization does not receive a parent organization automatically, so it needs an extra step before SSO can be configured.